Cortex Agents are AI agents, powered by Claude, that Snowflake customers build and deploy. Their job is to automate multi-step data workflows, covering the span from preparation to analysis. Snowflake's listing on the Claude Marketplace presents them under the heading of AI agent automation and says that the agents run on governed data, with observability and spend controls.